After a supplier bid has been recommended, the buyer is offered three ways forward: go further with that supplier, examine the other options, or seek clarification from the suppliers. None of them selects a bid or awards anything; each only expresses what the buyer prefers to do next. The supplier-quote-request skill in the Claude for Manufacturing plugin returns the matter to the buyer in these words: "Pursue <supplier>, look into the alternatives, or ask the suppliers to clarify?"